Next Monday a theater-ticket reseller plans to start restricting Claude to known networks, using a list entered months ago and ignored since. An admin should reread that IP allowlist before turning it on. While it is off, a stolen credential can change it through the Admin API (beta, header `anthropic-beta: admin-ip-allowlist-2026-10-22`) from any address, and whatever is stored applies once someone turns it on. `GET /v1/organizations/ip_allowlist` returns the ranges to review.

To follow edits afterward, the reseller can set up the Compliance API, whose Activity Feed records each range that a request adds or removes. Without it, a Claude Console organization has no record of who changed the list.

The watcher needs its own alarm. A write can block the very system that reads the feed, so the team should raise an alert when that system gets a 403.